**Describing a native MCP client that has no secret**

A native Model Context Protocol (MCP) client without a client secret still has to tell an authorization server its name, its redirect address and the grants that it uses. It declares `"application_type": "native"` and `"token_endpoint_auth_method": "none"` in JSON such as:

```json
{
  "client_id": "https://app.example.com/oauth/client-metadata.json",
  "client_name": "Example MCP Client",
  "redirect_uris": ["http://127.0.0.1:8090/callback"],
  "application_type": "native",
  "grant_types": ["authorization_code", "refresh_token"],
  "response_types": ["code"],
  "token_endpoint_auth_method": "none"
}
```

Hosted at the HTTPS URL given in `client_id`, this JSON is the client's Client ID Metadata Document (CIMD).